**I assumed a `thinking` block with no text was just padding, so our history cleaner removes those. Was that wrong?**

Yes. In the Claude API a `thinking` block's text is empty by default, and its `signature` carries the reasoning. A cleaner or serializer that skips blocks with empty `thinking` text is therefore filtering real thinking blocks.

That matters on models with preserved thinking, such as Claude Sonnet 5.5 and later, where replayed reasoning is checked against the conversation that produced it. Code that filters or reorders `thinking` or `redacted_thinking` blocks is a known cause of breaks. Kept blocks must form a contiguous window of the original sequence: dropping from the front, the back or both is fine, while a removal from the middle or a reorder fails the block after the gap.